What makes deferred browser or computer tools reachable in a Claude Messages API request? Once every enabled member of the client toolset defers, the only thing able to surface it is a non-deferred tool search tool, so that request has to include one. Prompt caching shifts as well. The cached prefix leaves out deferred definitions, so the breakpoint moves to some tool that loads normally. In field terms, members carrying `defer_loading` mean no `cache_control` on the toolset entry.